"Design it" is the first of the three steps that Anthropic lists for Claude 3D Builds, the beta feature in which Claude designs 3D models. A user begins this step with any of four kinds of input: a description, a photo, a sketch, or a CAD file. Changes to the resulting model can be made in two ways, since the user may ask Claude for them or adjust the model personally.